Enterprise Frontier Safeguards (EFS) has neighboring paths that are easy to confuse, so match your situation to one:

- You serve Claude to your own customers: follow the setup for offering EFS to customers, which is in beta.
- You want EFS for work done by your own team: get EFS for your internal organization.
- You accepted the zero data retention (ZDR) terms only, without the EFS terms: follow the User profiles guide instead.